**My Haiku agent has an advisor configured but ignores it. Can I remind it partway through?**

Yes. The advisor tool (beta, header `advisor-tool-2026-03-01`) lets a faster executor model consult a higher-intelligence advisor model during generation, and some executors call it less often than they should. The fix is a mid-conversation nudge, which is a short reminder that your application adds. If a Haiku executor finishes its first assistant turn without calling the advisor, send the reminder as another user message before the second assistant turn. In the Messages API, that means appending one more entry to `messages` in your agent loop, as in this Python line:

```python
messages.append({"role": "user", "content": "You have not consulted the advisor yet."})
```

A real reminder should also say when a consult is worthwhile, such as before committing to an approach.